# Design note: cache breakpoints for a tool-using agent on the Claude API

**Context.** The agent runs a loop on the Claude Messages API, appending blocks each turn without editing earlier ones. Prompt caching should let each request read the history that the previous request cached. A breakpoint is a block marked with `cache_control`. From it, the system looks back over at most 20 positions for an entry that an earlier request wrote.

**Decision 1: mark the final block of each request.** History is append-only, so the previous write stays valid, and the lookback reaches it provided that the turn adds fewer than 20 blocks. After a write at block 10, for instance, a request of 15 blocks marked at block 15 hits at block 10. It processes blocks 11 through 15 fresh and leaves a new entry at block 15.

**Decision 2: add nothing special for parallel tool calls.** On the Claude API, consecutive `tool_use` blocks occupy a single position in the lookback window, and consecutive `tool_result` blocks likewise occupy one. A turn with many parallel calls doesn't by itself push the previous request's entry out of reach.

**Decision 3: keep a second breakpoint for long turns.** Some turns may still carry the final breakpoint 20 or more blocks past the last write, where the lookback misses it. Since only previously written entries can be found, the second breakpoint goes in from the start, closer to that position, so that a write has accumulated there in time.

**Budget.** A request may define up to 4 breakpoints. The two left over can cache sections that change at different frequencies, such as tool definitions that rarely change and context that updates daily.